`CLAUDE_CODE_PROCESS_WRAPPER` and `processWrapper`, the two ways to point Claude Code at a required corporate launcher, have different minimum versions. The environment variable needs Claude Code v2.1.208 or later; an older version ignores it and starts every process unwrapped. The settings key needs v2.1.210 or later; an older version treats it as an unknown key, applies no launcher, and reports no error. After deploying either form, an administrator should verify that the running version applies it. The Self-exec entry in `/status` shows the resolved launch command.